**Three clocks in a running MCP tunnel stack**

Once a Claude Enterprise MCP tunnel is live and claude.ai members can use a private Model Context Protocol (MCP) server, the three parts of a typical install work on different timescales.

*Always on: `tunnel-client`.* The tunnel client starts the relationship with Anthropic from inside your network. It presents a connect token, opens outbound connections, and stays connected. The connection is therefore already in place when a member uses the connector, and Claude's encrypted request arrives over it.

*Per request: `mcp-proxy`.* The tunnel client hands the still-encrypted request to the proxy, which is the point of decryption. The proxy compares the request's hostname with its routes (named pointers to MCP servers), sends the request to the matching server, and receives the response. That response goes back encrypted through the tunnel client to Claude.

*On a schedule: `setup`.* The setup component has no place in the request path. After it has created the proxy's server certificate and the certificate authority (CA) that signs it, its scheduled runs renew the certificate.

Two working habits follow from these timescales.

At the long end, keep a calendar. The tunnel credentials are the connect token, the setup token, the CA and the server certificate, and operators should track the expiry dates of the tokens and the certificates even though renewal is scheduled.

At the short end, allow for calls that don't finish. A call through the tunnel can be interrupted, so a long-running tool, such as one that builds a large export, should be written so that running it again does no harm.